**Questions and answers on legal-builder-hub setup**

The legal-builder-hub plugin, in Anthropic's anthropics/claude-for-legal repository, finds and installs community legal skills. Its cold-start-interview skill runs the first-time setup.

*What does the interview write down?*
It writes a practice profile, and the skill instructs Claude to keep it short. Three things go in: the profile, the installed skills and the registry preferences. The structure comes from the template at `${CLAUDE_PLUGIN_ROOT}/CLAUDE.md`.

*Which registry is watched from the start?*
The default is lpm-skills, at github.com/legalopsconsulting/lpm-skills. It deals with legal project management and is practice-area agnostic. Others can be added through `/legal-builder-hub:registry-browser`.

*Why does setup include the question "Want to see what I can help with?"*
The skill says this offer solves the cold-start problem (not knowing what to do first) and the value-prop problem (not knowing what the plugin can do) together. On a yes, Claude is to show a specific list of the plugin's capabilities, not a generic template.

*Is the offer always made?*
No. It is skipped if the user already named a concrete first task during the interview.

*How can a skill's design be evaluated?*
Run `/legal-builder-hub:skills-qa`. It evaluates a skill against the Legal Skill Design Framework, with its nine design parameters, three failure modes and trust-surface check.

*Can the interview be repeated?*
Yes, in three ways. `/legal-builder-hub:cold-start-interview --redo` gives a full re-interview, `/legal-builder-hub:cold-start-interview --redo <section>` covers one part, and `/legal-builder-hub:cold-start-interview --check-integrations` re-checks what is connected.